Getting higher output tokens per second from Claude Opus 5.6 means running it on Google Cloud. The Anthropic managed offering provides the speedup in both the Messages API and Managed Agents, and the Google managed offering provides it in the Messages API. Neither Microsoft Foundry nor the Claude API has an entry for this model and feature pairing. The feature is fast mode.